Swarm is League's own orchestration layer, built on Claude Code. Engineers at the healthcare software company use it to run as many as fifty agents at once on one problem. Each agent takes a real piece of the build, writes the code, runs the tests and opens a pull request. Jordan Christensen, League's SVP of Data and AI Engineering, told Anthropic that nobody watches the agents work, and nobody needs to, because nothing ships until an engineer reviews it and signs off.